**The life of a customer-linked workspace in Enterprise Frontier Safeguards, stage by stage**

A platform that lets a customer hold its own Enterprise Frontier Safeguards (EFS) bucket moves through four stages, and responsibilities shift between platform and customer along the way.

**Stage 1: linking.** The platform links a workspace to that customer and no other. The customer's bucket is attached to the workspace, and so is the customer's key if there is one.

**Stage 2: first use.** The platform starts sending the customer's traffic through the linked workspace. This step is hard to take back: after a workspace uses the bucket, the platform can't delete its storage destination.

**Stage 3: review.** Safety Cases for this customer go to the customer's own team to review. The team can read them, and they show part of the platform's prompts and instructions. When a request leads to a Safety Case, the bucket also receives a Transcript, meaning a readable copy of prompts and responses that the team can open. A request that leads to no Safety Case puts no Transcript in the bucket.

**Stage 4: upkeep.** The customer's commitment continues after setup. It should plan to keep:

| Item | Applies when |
|---|---|
| The bucket | Always |
| The key | The customer supplied one |
| Anthropic's access to the bucket and any key | Always |

Because of the limit in stage 2, the platform does well to raise the stage 4 list with the customer during stage 1, before any traffic reaches the bucket.